**Knowing the real problem before picking up a tool**

Before turning to any AI tool on a creative project, you should be able to say what problem you are really trying to solve. Claude Academy's AI Fluency for Creative Work course places that clarity ahead of understanding the tool and ahead of assigning any work. Its name for this first of the three Delegation steps is Problem Awareness.